Restricted changes apply to some organizations that use the Claude Tag API (beta, Claude Enterprise organizations only). These organizations can't add or update Claude Tag Bundle credentials, the stored secrets that let Claude work with outside services from Slack, through the API. Organizations that store data outside the US are among them. Rotating a secret is an update, so it is unavailable to them through the API as well.